**The Charges API as a legacy pattern**

A developer reaching for Stripe's Charges API while working with Claude can expect a warning that it is a legacy pattern, and can expect to be pointed toward Stripe-hosted checkout and the Payment Element. This steering is described in the claude.com marketplace listing for the tool that provides it, the Stripe plugin for Claude.